Production approval for a new Skill depends on showing that it activates on the right queries, produces good output, and causes no regressions anywhere in the organization's active Skill set. Gathering that evidence takes evaluations of the Skill by itself and evaluations with the already deployed Skills present. In the lifecycle of Agent Skills for Claude, these are evaluation in isolation and coexistence testing.